"This app received the following while you were working." is one of two opening lines recommended for Claude Opus 5.6 when a mid-conversation system message (a `"role": "system"` entry in Claude Messages API `messages`) follows tool results. It introduces text that comes from the application. The other line, "The user sent the following message while you were working.", introduces the user's own words. Without such an introduction, Claude Opus 5.6 might ignore content like a decision or a handoff note.

```json
{
  "role": "system",
  "content": "This app received the following while you were working. The release is postponed."
}
```